**I passed `stream_idle_timeout: nil` in my Ruby code, so my Claude stream can now run forever, right?**

Only if no `timeout` is in play. In the Anthropic Ruby SDK, `nil` removes one thing: the limit on how long a started stream may go without data, which is 5 minutes by default. A `timeout` that you set on the client or in `request_options` still ends a stream that outlasts it.

```ruby
anthropic = Anthropic::Client.new(timeout: 120)
stream = anthropic.messages.stream(
  max_tokens: 1024,
  messages: [{role: "user", content: "Hello, Claude"}],
  model: Anthropic::Model::CLAUDE_OPUS_5_6,
  request_options: {stream_idle_timeout: nil}
)
```

This stream has no idle limit, yet it is ended once it runs past 120 seconds. To keep an idle limit of a different length, pass a number of seconds in place of `nil`.